Zero data retention (ZDR) for a platform's end customers comes with conditions of its own and a status field of its own. On Claude Platform, end customers apply for ZDR from the Verification Portal enrollment link, the URL you create for a customer's user profile, if Anthropic has told you that your customers apply this way.